CloudZero, Datadog, Grafana Cloud, Harness, Honeycomb, Tempo and Vantage offer ready-to-use integrations that monitor Claude API usage and cost without custom code, through dashboards, alerting and analytics. CloudZero is a cloud intelligence platform for tracking and forecasting costs. Datadog provides LLM Observability with automatic tracing and monitoring. Grafana Cloud has an agentless integration with out-of-the-box dashboards and alerts. Harness is a FinOps platform for cloud and AI cost management. Honeycomb offers advanced querying and visualization through OpenTelemetry. Tempo attributes usage and cost to Jira work items. Vantage is a FinOps platform for LLM cost and usage observability.